# Troubleshooting: Claude Code refuses, or fails to refuse, a model switch

**A switch is blocked or asks for confirmation.** Look for PreModelSwitch hooks. You or your organization can configure them, and they run before a requested model switch applies, with the power to block it or to ask you to confirm.

**The refusal includes `so organization-managed PreModelSwitch hooks could not be checked`.** This message comes from Claude Code versions before v2.1.323. Update Claude Code.

**A switch went through that your organization's hook should have stopped.** When a managed plugin or its hooks fail to load, switching is still allowed and that plugin's PreModelSwitch hooks don't run. Any other PreModelSwitch hooks that did load keep running and can still block the switch. To find and repair the failure:

1. Run `/plugin` in the session and open the **Errors** tab.
2. If the tab lists nothing, start a new session from the shell with `claude --debug`, switch to a different model and read the debug log.
3. Once you have fixed the plugin, or a plugin update has delivered your admin's fix, run `/reload-plugins` to get its hooks running.

**A model ID is refused in the Desktop app or through the Agent SDK `setModel()` method.** Hooks may not be the cause. From Claude Code v2.1.268, the first switch to an ID in a session is confirmed with your provider, on every provider, and an ID that the provider doesn't offer is refused right then instead of failing on the next request. IDs that Claude Code accepts locally, such as your custom model option, skip the confirmation. A switch made from a Remote Control device on the Anthropic API is checked locally, with no request sent.